`user.id` is the field to join on when a local session transcript from the Claude Compliance API (Claude Enterprise only, sessions on users' machines) needs an email address. The messages endpoint doesn't resolve addresses, so its `session` envelope always contains a user like this:

```json
"user": {
  "id": "user_01GpKpLmNoPqRsTuVwXyZaBc",
  "email_address": null
}
```

That `null` doesn't mean the account was deleted. Match the ID against the local session list endpoint or `GET /v1/compliance/apps/sessions/local/{session_id}` to get the address.